Regional directors at a gym chain already see staff requests for more Claude usage in a mobile admin app. Now they want Yes and No buttons, and the developer needs to know what to call and whether the app's existing read-only credential will do.

On Claude Enterprise, the Spend Limits API has one endpoint per decision:

```
POST /v1/organizations/spend_limit_increase_requests/{id}/approve
POST /v1/organizations/spend_limit_increase_requests/{id}/deny
```

The `{id}` identifies the member's spend limit increase request. A key that carries only `read:spend_limits` is enough to list requests but not to act on them, because `POST` endpoints need an Enterprise Admin API key with the `write:spend_limits` scope. The organization's primary owner creates such keys in claude.ai and selects their scopes. An app that both lists and decides needs both scopes available to it.